**The `toolset_name` filter ignores every other tool**

The `toolset_name` filter in a Python processing function for Claude Platform's `computer_toolset_20260801` lets through computer use calls and nothing else:

```python
if block.type != "tool_use" or block.toolset_name != "computer":
    continue
```

That is sufficient when the computer toolset is the only thing declared in `tools`. Once the bash tool, the text editor tool, the browser use tool or a custom tool joins the same array, its `tool_use` blocks hit the `continue` and are dropped. Add routing for those calls at this point in the loop.